**A nightly script starts before its tools are connected**

Camille runs Claude Code non-interactively each night to summarize support tickets. The ticket tools come from an MCP server, a program that supplies tools to Claude, and it is slow to connect. On some nights the first turn begins while the server is still connecting.

`CLAUDE_CODE_MCP_STARTUP_WAIT_MS` sets how many milliseconds the first turn of a non-interactive session waits for MCP servers that are still connecting, in place of the default first-turn wait. Camille's script sets 30 seconds before it runs `claude -p`:

```bash
export CLAUDE_CODE_MCP_STARTUP_WAIT_MS="30000"
```

Some servers keep a wait of their own regardless of the value, and `0` skips the wait for every other server. In a self-hosted environment, the variable changes only how long the wait lasts. It requires Claude Code v2.1.274 or later.